**Claude Agent SDK (formerly the Claude Code SDK)**

The Claude Agent SDK is the name Anthropic gave to what had been called the Claude Code SDK. Anthropic announced the renaming in its article "Building agents with the Claude Agent SDK," dated September 29, 2025. The SDK is the agent harness that powers Claude Code, Anthropic's agentic coding solution. Anthropic's stated reason for the new name was that the same harness can power many other types of agents too, and it wanted the name to reflect that broader vision.